An operations assistant copies lead details into a spreadsheet and needs to know which fields to expect each time. The Apollo plugin's enrich-lead skill tells Claude to format the contact card exactly like this template:

```
**[Full Name]** | [Title]
[Company Name] · [Industry] · [Employee Count] employees

| Field | Detail |
|---|---|
| Email (work) | ... |
| Email (personal) | ... (if revealed) |
| Phone (direct) | ... |
| Phone (mobile) | ... |
| Phone (corporate) | ... |
| Location | City, State, Country |
| LinkedIn | URL |
| Company Domain | ... |
| Company Revenue | Range |
| Company Funding | Total raised |
| Company HQ | Location |
```

The card opens with the bold full name and the title, then a line of company name, industry and employee count. The two-column table follows. Revenue appears as a range, funding as the total raised, and the personal email is marked "if revealed." The assistant can set up her columns to match these rows.